**The Productivity Plugin: An Overview**

Productivity is a plugin listed in the Claude marketplace. Its listing gives it three jobs: managing tasks, planning the user's day, and building up memory of important context about the user's work. To keep that material organized and on track, the plugin syncs with the user's calendar, email, and chat.

The central idea in the listing is persistence. Productivity is described as giving Claude a persistent understanding of a person's work, and it does so through three components. The first is task management, the second is workplace memory, and the third is a visual dashboard.

Workplace memory concerns what Claude knows about the user's surroundings. According to the listing, Claude learns the user's people, projects, and terminology, and the stated aim is that it "acts like a colleague, not a chatbot."

Task management rests on a task list kept in markdown format. The plugin manages this list, and Claude has three relationships to it: Claude reads the list, writes to it, and executes against it. A user adds tasks naturally, by bringing them up in conversation. From there, the listing assigns Claude three continuing duties, which are tracking the status of tasks, triaging items that have gone stale, and syncing with external tools.